**I assume that with the `ncr-writeup` skill I have to ask Claude to look for earlier occurrences of a defect. Correct?**

No. The `ncr-writeup` skill in Anthropic's Claude for Manufacturing plugin tells Claude to run the recurrence search automatically when the nonconformance report (NCR) is written, without waiting until somebody thinks to ask for it. A recurrence search checks the plant's earlier quality records to see whether the problem has appeared before. The skill ties the search to creation because the moment of detection is the only moment anyone is looking at that part and that defect. In its words, "if the question is not answered then, it is not answered at all."